**Does the Pitch plugin know anything about teamspaces, folders or who's in the workspace?**

Yes. Among the tools that the Pitch plugin for Claude lists in the Claude marketplace, five deal with workspace information:

```
get-workspace-info
get-teamspace
list-teamspaces
list-folders
list-workspace-members
```

Their names cover the workspace as a whole, a single teamspace or the list of them, folders, and the workspace's members. The plugin also offers two more tools, `get-job` and `list-pitch-skills`. Organizing your workspace is one of the abilities that Pitch's listing names, along with building decks, sharing them through links and tracking engagement.